**Lesson: setting your own spend limits and telling them apart from the tier cap on Claude Platform on AWS**

Two kinds of monthly ceiling can halt API traffic on Claude Platform on AWS. The tier cap comes with the Start, Build, or Scale usage tier. Spend limits are lower amounts that an admin chooses.

To create one, open `platform.claude.com/spending/spend-limits` in the Claude Console with the Admin role:

1. Add a recipient first, since a limit requires one. An address in **Email recipients** under **Organization limit** satisfies both kinds of limit. For a workspace limit alone, an address under **Workspace limits** suffices.
2. For the organization, find **Monthly spend limit** under **Organization limit** and click **Set limit** or **Adjust limit**.
3. For a workspace, pick it from the dropdown under **Workspace limits** and use the same buttons.

The value is in US dollars at list prices.

| | Tier spend cap | Limit you set |
| --- | --- | --- |
| Status code | HTTP 429 | HTTP 400 |
| Applies to | The organization | The organization or one workspace |
| Ends by itself | 00:00 UTC on the 1st of next month | 00:00 UTC on the 1st of next month |
| Ends sooner | Move to a higher tier | Raise or remove the limit |

*Check yourself:* a client gets the spend-cap 429 on the 20th and retries with longer delays. Will it recover? Not that month, unless the organization reaches a higher tier, so the useful step is to request one.